Tomás looks after a scheduled script that has Claude Code inspect some cloud resources with `aws` and then make an SSH-signed `git commit`. Both commands work when he types them himself, yet they fail in the unattended run.

The likely cause is Claude Code's Bash sandbox. With the sandbox on, commands that need credentials, such as `aws` or an SSH-signed `git commit`, can fail in a non-interactive `claude -p` run. In Claude Code v2.1.341 or later, the sandbox hides common credential locations by default. Retrying the command outside the sandbox doesn't always rescue the run: if that retry needs approval and nobody is there to give it, the retry is denied.

Tomás therefore has to give the sandboxed command access to his credentials ahead of time, and he has to do it on the machine that runs the script.